An MCP tunnel is a feature of Claude Platform (in research preview) and Claude Enterprise that gives Claude a path to a Model Context Protocol (MCP) server running inside your private network. One example is an internal knowledge base whose MCP server is private. With a tunnel in place, Claude can reach that server and search the knowledge base.